The head of a small reporting team pastes the same ground rules at the top of each request to Claude in Slack, and colleagues often forget them. Claude Tag, which is Claude working in Slack on Team and Enterprise plans, keeps such rules in `Channel instructions`, set on the channel's Configure page. They are standing guidance read in every session in that channel, and they outrank channel memory, the notes Claude Tag records as it works. Instructions cover tone, scope, what to route to a human, and what never to touch. His might read:

```
Keep answers short and cite the dashboard you used. Only take on reporting questions for this team. Route anything about customer contracts to a human. Never touch production configs.
```

With `Channel member edits` set to `Block`, ordinary members can't edit them, but an assigned channel manager still can.